Building a business case, a finance partner for a security department finds percentages too abstract. He asks for a before-and-after comparison from a real team, in hours and minutes.

Anthropic's case study on Artemis, a cybersecurity startup whose investigation agents are powered by Claude, contains one. Before adopting Artemis, the security team at one enterprise customer averaged two hours per investigation. The same cases now produce structured, evidence-cited reports and response actions in less than five minutes, according to the case study. The comparison covers like-for-like cases, and the output includes response actions as well as the written report. In his document he should present it as the result of a single unnamed enterprise customer reported in the Artemis case study.